To ask the Claude Agent SDK research agent in Anthropic's claude-cookbooks repository a single question without starting a server, a developer hands the container an API key and a prompt as environment variables on the `docker run` command line:

```bash
docker run --rm -e ANTHROPIC_API_KEY="$ANTHROPIC_API_KEY" -e PROMPT="<question>" research-agent
```

The key goes in `ANTHROPIC_API_KEY` and the question goes in `PROMPT`. The process exits after that one prompt, which is the behavior of the Tier 1 Local Docker setup's ephemeral mode.